A construction firm's login server accepts traffic only from a list of known IP addresses. Staff can sign in from their browsers, but connecting a Claude agent to the project-schedule tools fails partway through authorization.

With MCP tunnels on Claude Platform (research preview), OAuth breaks when a source-IP allowlist on the authorization server blocks Anthropic's back end. That back end needs to reach `/token`, `/register` and the discovery endpoints.

Allowlisting Anthropic's egress ranges is one option. A firm that prefers otherwise can split the traffic: backend-to-backend OAuth calls travel through the tunnel, while the browser-facing `/authorize` endpoint stays on the existing public hostname. The setup has three parts: add a proxy route for the authorization server, serve discovery metadata that points only `authorization_endpoint` at the allowlisted host, and have the MCP server name the tunnel hostname as its authorization server.